**Q: I figured chatting in the Claude app and coding in Claude Code had separate allowances. Is that wrong? And how can I tell what's left?**

They share one set of limits. On Pro, Max, and Ultra plans, all activity in Claude and in Claude Code counts against the same usage limits, so an afternoon of research in the Claude web, desktop, or mobile app also uses up capacity that Claude Code would draw on, and the reverse is true too. You have two ways to keep track. Warning messages appear as you approach any limit, and you can check your remaining plan allocation from inside Claude Code with this command:

```
/status
```